**An alert with a blank message**

A site reliability engineer gets paged because a code-review agent failed, but the alert body is empty. Her handler forwards only the final text.

With the Python Agent SDK, a `ResultMessage` that has `subtype="success"`, `is_error=True` and a `stop_reason` other than `"refusal"` or `"tool_deferred_unavailable"` means the turn ended on an error that Claude Code reported instead of a model response, such as an API error. Three fields describe it: `terminal_reason` gives the cause, `result` gives the message, and `api_error_status` gives the HTTP status when the API returned one. Since `result` can be empty here, the alert should also include `api_error_status` and the content of the preceding `AssistantMessage`.

```python
def alert_body(msg, last_assistant):
    # msg: ResultMessage, last_assistant: the AssistantMessage before it
    return {
        "cause": msg.terminal_reason,
        "http_status": msg.api_error_status,
        "detail": msg.result or last_assistant.content,
    }
```